The remote Microsoft 365 connector is a server that Anthropic hosts for Claude Desktop on 3P (third-party). It gives Claude access to an organization's Outlook, OneDrive, SharePoint, and Teams data. Because Anthropic runs the server, data in transit passes through Anthropic's infrastructure, which is based in the United States. Anthropic does not collect or store any of the data that transits the server. Whatever Claude reads through the connector becomes part of the conversation, and that conversation goes to the organization's inference provider.